**Decision guide: which Linear GraphQL field reads the issues you want?**

The Linear GraphQL API offers several ways to read issues. The choices below come from the API reference of the linear-api skill in the anthropics/claude-tag-plugins repository.

**One known issue.** Call `issue(id:)`. It accepts the issue's UUID or its human identifier, so `issue(id: "ENG-123")` works.

**The caller's own issues.** Query `viewer`, which has `assignedIssues(...)` and `createdIssues(...)`.

**Everything in one team, project or cycle.** Each of `team(id)`, `project(id)` and `cycle(id)` exposes its own `issues(...)` list.

**Structured conditions across the workspace.** Use `issues(filter, orderBy, first, after)`. Relation filters nest, so `{ team: { key: { eq: "ENG" } } }` narrows the list by team key. Fields placed side by side at the top level of one filter object are implicitly AND'd, while alternatives need an explicit `or` array (an `and` array exists as well):

```graphql
filter: { or: [ { priority: { eq: 1 } }, { title: { contains: "crash" } } ] }
```

**Matching text.** Full-text search is `searchIssues(term, first, after, filter, includeComments)`. An older field, `issueSearch(query, first, after)`, rests on the same idea but lists fewer arguments and names its text argument `query` rather than `term`.

**A number rather than a list.** List fields in Linear are connections, paged lists that expose nothing beyond `edges`, `nodes` and `pageInfo`. None of them carries `totalCount`, so counting the results of `issues` means walking through every page and tallying `nodes`. The search payloads `searchIssues`, `searchProjects` and `searchDocuments` differ here and do return `totalCount`.